**Why does `/install-github-app` just print a message in my Claude Code background session instead of opening its dialog?**

A background session runs without an interactive terminal of its own, and a command that opens an interactive dialog can't do so while no terminal is attached. Three things respond with a message in that state: `/install-github-app`, the `/mcp` settings list, and the authentication actions in the MCP server menu. The wording names the command that was refused. Attach to the session from agent view and run the command again, since these commands work normally while a terminal is attached. The exception is v2.1.208 through v2.1.212, where Claude Code refused them even with a terminal attached.